Four current Claude models cover different kinds of work on the Claude API:

- **Claude Opus 5.6:** the recommended default for most work, complex agentic coding included.
- **Claude Fable 5.2:** the step up for the hardest long-running agentic and research tasks, at 2x Claude Opus 5.6 pricing.
- **Claude Sonnet 5.6:** tasks that need both speed and intelligence.
- **Claude Haiku 5.5:** fast, cost-effective tasks.

Claude Opus 5.6 and Claude Fable 5.2 require 30-day data retention, although some organizations qualify to use them with zero data retention (ZDR).